**How do I actually get the self-hosted Agent Proxy onto my Linux VM? The key file is already in place.**

Use the `download` subcommand of Claude Code. The self-hosted Agent Proxy is in public beta, and you fetch it from your own terminal on the VM, running as the proxy's account. Give the full path of that account's `claude` and the path of the file that holds the Agent Proxy key:

```bash
sudo -u agent-proxy -H /var/lib/agent-proxy/.local/bin/claude self-hosted-agent-proxy download --key-file /etc/agent-proxy/agent-proxy-key
```

Here `agent-proxy` is the proxy's account and `/etc/agent-proxy/agent-proxy-key` is the key file. Order matters in one case: when the VM's outbound traffic goes through an egress proxy, configure the egress proxy settings before you run the command.